`GET /v1/organizations/users` is the Admin API endpoint that lists the members of a Claude Enterprise (claude.ai) organization. Results are ordered by when each person was added, with the most recently added member first. The request needs an Enterprise Admin API key carrying the `read:members` scope. In the Python SDK, with the key in the `ANTHROPIC_API_KEY` environment variable, the call looks like this:

```python
client = anthropic.Anthropic()

users = client.organization.users.list(limit=20)

for user in users:
    print(f"{user.id}: {user.email} ({user.role})")
```